**Q: We run Claude Code through Amazon Bedrock. I turned thinking off, yet the model still seems to reason before it answers. Did my setting not save?**

Your setting may have saved fine. On third-party providers such as Amazon Bedrock and Microsoft Foundry, models with adaptive reasoning may still think when thinking is turned off in Claude Code. Adaptive reasoning makes thinking optional on each step, so the model answers routine prompts faster and saves deeper thinking for steps that benefit from it. Fable models, Sonnet 5 and later, Haiku 5.5, and Opus 4.7 and later always use it.

On these providers, the way to get less thinking is to lower the effort level. Run `/effort` in your Claude Code session and choose a lower level, or start the session with the `--effort` flag.